**Q: My team lead wants us to prototype with MCP tunnels on Claude Platform next sprint. Is there anything to sort out before we plan the work?**

Yes, access comes first. MCP tunnels on Claude Platform are in research preview, so trying them depends on requesting access. The request form is at https://claude.com/form/mcp-tunnels.

Submit the form before you schedule work on the tunnel stack (cloudflared, the proxy and your upstream MCP servers), since the prototype depends on it. If your team is on Claude Enterprise rather than building on Claude Platform, look at MCP tunnels in Claude Enterprise, which is covered separately. The research preview status and the request form described here apply to Claude Platform.